On a shared university lab server, a graduate student finds a Claude API key in an environment file left by a former colleague. The lab and the department each have their own Anthropic organization, and nobody remembers which one issued the key.

One request settles it. On February 10, 2025, Anthropic added the `anthropic-organization-id` response header to all Claude API responses. Its value is the organization ID associated with the API key used in that request.

The student makes any Claude API call with the unknown key, prints the response headers, and reads `anthropic-organization-id`. Repeating the call with a key known to belong to the lab gives a second ID to compare. If the two values match, both keys belong to the same organization.